**How to show readable names for sensitivity labels from the Compliance API**

In its beta support for Microsoft Purview sensitivity labels, the Compliance API for Claude Enterprise lists each label as an entry in `purview_sensitivity_labels.labels`. A report needs a name such as Confidential beside each entry. These steps produce one.

1. **Collect the entries.** Read them from Get file metadata (files in chats), from the `files` entries of Get chat messages, or from the Activity Feed activities `claude_file_uploaded`, `claude_project_file_uploaded`, and `claude_project_document_uploaded`.

2. **Key on `label_id`.** Every entry has this GUID, for example `1e5447a7-0548-4856-b1af-4c253c3ad016`. Any other field can be `null` or left out.

3. **List your labels in Microsoft Purview.** That list maps each `label_id` to its display name. Build a lookup table from it and join on the GUID.

4. **Use `label_name` only as supplementary information.** This optional field is the name stored inside the file, and it can differ from the display name in Microsoft Purview.

`label_name` is missing in several predictable cases:

| Case | `label_name` |
| --- | --- |
| File metadata or chat messages | Can be returned |
| Activity Feed | Not returned |
| File uploaded before December 9, 2026 | None |
| File uploaded later | Present only if the file stores a name, and some don't |

Keep the origin of the data in mind when you present the result. The values come from the uploaded file, and a person with edit access to that file can change or remove them, including `label_id`, before the upload takes place.